Rising traffic next to a flat cost has a simple explanation on the Claude Console's User profiles page. When a customer linked through Claude Platform OAuth (beta) pays for a request, **Requests** and **Tokens** both count it, and the cost figure stays where it was. The page won't tell you the amount that the customer paid or the rates that they were charged. The only cost it shows is the app owner's, measured before any credits from Anthropic are applied, under the label **Your spend**.